**Claude Platform on AWS, self-hosted sandbox: what credentials does the worker use?**

There are two options. On Claude Platform on AWS, a Claude Managed Agents (beta) self-hosted sandbox worker can authenticate with AWS IAM using SigV4, or with an API key that you generate in the AWS Console. The worker is the process on your infrastructure that claims sessions from the environment's queue and runs the agent's tool calls.

Pay attention to which console issues the key. An API key from the AWS Console is a supported credential, while an environment key generated in the Claude Console doesn't work on Claude Platform on AWS.